Marco is setting up a video-transcoding agent through Claude Platform on AWS, with commands running on his studio's machines. His checklist, copied from a colleague who uses the Claude API, says to generate a special key for the program that executes those commands.

He can cross that step off. In Claude Managed Agents (beta), this setup is a self-hosted sandbox, and the program is the worker, which carries out the agent's bash and file tool calls. His colleague's worker authenticates with an environment key generated in the Claude Console.

On Claude Platform on AWS, the worker authenticates with the platform's credentials instead of an environment key. Claude Models on Google Cloud (Anthropic managed) works the same way. Marco therefore configures his worker with his platform credentials and has no environment key to put on the host.